**Q: I work across a couple of Endor Labs namespaces. Am I right that I can change the active one from Claude Code just by asking?**

Yes. With the Endor Labs Agent Kit plugin installed in Claude Code, you change your active Endor Labs namespace with a prompt. The plugin's marketplace listing gives this example:

```
switch to namespace my-company.my-project
```

Here `my-company.my-project` is a sample value, so replace it with the namespace you want to use. The plugin's setup skill collects your namespace during onboarding, and this prompt is how you move to a different one.